**Reference card: Claude streaming refusals, platform by platform**

A streaming refusal is the ending that a Claude response gets when a safety classifier stops it for a possible policy violation as it streams. The seven supported platforms fall into two groups.

| Platform | Messages API | Managed Agents |
| --- | --- | --- |
| Claude API | Available | Beta |
| Claude Platform on AWS | Available | Beta |
| Amazon Bedrock | Available | Not listed |
| Amazon Bedrock (bedrock-runtime) | Available | Not listed |
| Claude Models on Google Cloud (Anthropic managed) | Available | Not listed |
| Claude Models on Google Cloud (Google managed) | Available | Not listed |
| Microsoft Foundry | Available | Not listed |

Every Available or Beta entry covers all models.

**Three AWS-related rows are easy to confuse.** Claude Platform on AWS belongs with the Claude API, and those two are the only platforms with entries for both APIs. The two Amazon Bedrock rows have a Messages API entry and nothing for Managed Agents.

**The two Google Cloud rows match.** Whether Anthropic or Google manages the models, streaming refusals are Available in the Messages API, which is the one API listed. Microsoft Foundry has the same entry.

**Each column implies a different signal.** In the Messages API column, look for a stream that ends with `stop_reason` `"refusal"`. In the Managed Agents column, the behavior is always on even though its status is Beta: the refused turn ends, the session goes idle, and a `session.status_idle` event reports it. On that event, treat the turn as refused if `stop_details.type` or `stop_reason.type` is `"refusal"`.